`"version": "1.0"` is a typical top-level entry in Anthropic profile files, which the Claude SDK and the `ant` CLI read. The value is a string in `major.minor` format, it appears in the config file and in the credentials file, and the SDK writes it automatically. A config authored by hand may omit `version`, in which case the SDK treats the file as the current version.